Agency is the term that Claude Academy's course "AI Fluency: Framework & Foundations" uses for one of three ways people engage with AI. Under Agency, the person configures the AI so that it works independently on their behalf. The person does the configuring, and the AI then does the independent work. Automation and Augmentation are the other two ways.